Bluenote, which builds AI agents for life sciences organizations, uses model orchestration, meaning that it routes work among several models rather than relying on one. CTO and Founder Katsuya Noguchi said, "We support a suite of foundation models behind the scenes and use smart routing to pick the best model for each task." He named Claude as the default for high-stakes regulatory and compliance documentation, and Anthropic's case study adds that Claude is the default for scientific, technical reports.